A custom Claude widget, made by Claude in a chat in Claude for iOS (beta on Pro, Max, and Ultra; iOS 26.4 or iPadOS 26.4 or later), is added to the Home Screen like this:

1. Open the Claude app once so the device gets the widget.
2. Touch and hold the Home Screen, then tap "Edit."
3. Tap "Add Widget."
4. Choose Claude and swipe to Widgets in the wanted size.
5. Tap "Add Widget," which opens a sheet.
6. Tap "Choose," then the widget.
7. Tap outside the sheet to close it.

The small size can also show in StandBy, CarPlay, and on an iPad Lock Screen.